For a firm building a custom application on the Claude Platform, the extra configuration options are worked out directly with its account team. Questions about the chat product on web and desktop (Claude.ai) or about the desktop application (Claude Cowork) are treated differently: Anthropic answers common ones in writing, such as where the products are hosted and what gets installed on user endpoints. Those answers make up the CIO and IT leader FAQ of the Claude for legal adoption roadmap.